**Which fields should I log when a Files API call fails?**

*I see `type` twice in the body and can't tell which one matters. Claude API, raw HTTP.*

The body is JSON with three top-level members: `type`, `error` and `request_id`. The outer `type` is `"error"`. The specific kind of failure is inside the nested `error` object, which has its own `type` and a `message`:

```json
{
  "type": "error",
  "error": {
    "type": "not_found_error",
    "message": "File `file_011CNha8iCJcU1wXNR6q4V8w` not found."
  },
  "request_id": "req_011CQFYcrRp7mCHLDsAYT8Qt"
}
```

Log the HTTP status, `error.type`, `error.message` and `request_id`. This example is the 404 response, whose nested type is `not_found_error`. You get it both when the `file_id` doesn't exist and when you don't have access to that file.